**If I put my own origin in `ALLOWED_ORIGINS`, does the MCP Inspector just add it to the ones it already allows?**

No, it swaps the list out. In the MCP Inspector's web backend, `ALLOWED_ORIGINS` is an allow-list of origins separated by commas, and setting it replaces the default list without merging. After you set it, the allowed origins are the ones you wrote, so name every origin that you need in the one value:

```bash
ALLOWED_ORIGINS=https://inspector.example.com,https://tools.example.com mcp-inspector --web
```

There is a useful side effect: the hostname of each `ALLOWED_ORIGINS` entry is always accepted in the `Host` header as well, so those names do not need repeating in `MCP_INSPECTOR_ALLOWED_HOSTS`.